A solutions architect preparing a design review wants a picture of how the major parts of a legacy warehouse system depend on each other, in a file separate from the written report.

The `modernize-assess` command of the code-modernization plugin tells Claude to write that file alongside `ASSESSMENT.md`:

```
analysis/$system/ARCHITECTURE.mmd
```

`$system` is the name of the system being assessed. The file holds the domain diagram produced by the legacy-analyst subagent. Earlier in the command, that subagent is asked to map the 5–12 major functional domains and how they depend on each other through control flow and shared data. It returns a Mermaid `graph TD` of the domains, clustered with `subgraph`, with at most ~40 edges.

The Architecture at a Glance section of `ASSESSMENT.md` carries the domain table and refers to this diagram.